**How to Prepare a Canva Batch with the social-content-engine Skill**

These steps follow the Okonkwo Mechanical worked example in the social-content-engine skill, part of Anthropic's small-business plugin. They apply once the owner has locked the content calendar.

**1. Show the generation budget and ask to proceed.** A candidate is one design option for a calendar row, and the default is 3 per row. With six Canva rows, Claude shows the owner:

```
Generation budget for this batch:
  Canva rows:          6
  Candidates per row:  3
  Total designs:       18
  API calls (approx):  ~90
```

The owner, Ray, accepts the default, and the figure of 3 is locked for the session.

**2. State the pacing.** The example gives Canva's limit as 100 requests a minute. Generation therefore runs one row at a time with a 30-second gap, which Claude estimates at about 2 minutes for this batch.

**3. Take a slot inventory.** This means comparing a template's image slots with the photos supplied. The Jul 15 before-and-after template has two slots, `Before_Image` and `After_Image`, and Ray sent only `kirby_after.jpg`. Claude offers two options: Ray sends the before photo, or the post switches to a single-image template. Had the check been skipped, the second slot would have rendered a stock landscape and the post would have looked finished.

**4. Confirm the uploads.** Ray finds the before shot. Claude polls each image upload until it reports success and records each asset ID.

**5. Start generating.** Generation begins only after step 4 is complete for every image, and then proceeds row by row at the stated pace.